Superhuman Mail, a Claude marketplace plugin for Gmail and Outlook, includes tools for reading and searching mail among the 24 that it lists. They are:

```
query_email_and_calendar
list_threads
get_thread
get_message
get_attachment
get_labels
list_splits
```

Searching inboxes and calendars is one of the tasks that the plugin's listing says can be carried out from Claude.